**One key per rollup rule**

Only one asset key can be the target of any single TRES Finance rollup rule. This matters when a user scopes an analysis to something broader, because USDC is not necessarily a single key; it may cover many keys across many chains. TRES Finance calls that broader grouping an asset class, and the tres-rollup-rules skill for Claude Code points out that a class and a key are different things.